**Once tokens start flowing, the whole answer is guaranteed, isn't it?**

*I pipe Claude's streamed output straight into the next step of my pipeline, assuming any failure would happen before the first token.*

That assumption is unsafe. A Claude API stream can be interrupted partway, leaving your code with incomplete content, so handle partial responses deliberately. In the Python SDK, one way is to pass the result downstream only after `get_final_message()` returns, and to treat a lost connection as an unfinished reply.

```python
response = None
try:
    with client.messages.stream(
        model="claude-opus-5-6",
        max_tokens=64000,
        messages=[{"role": "user", "content": "Write a story"}]
    ) as stream:
        for text in stream.text_stream:
            print(text, end="", flush=True)
        response = stream.get_final_message()
except anthropic.APIConnectionError:
    print("\n[Output above may be incomplete. Please retry.]")
```